When a Claude Enterprise organization creates an RBAC Group by calling the Claude API, the new group is marked with the value `"direct"`. That value is the group's source type, and a developer reads it from the `source_type` field of the response to `POST /v1/organizations/rbac_groups`. Groups made with this beta endpoint, which no organization outside Claude Enterprise can use, therefore come back showing `"source_type": "direct"`.